**I'm getting a 404 from Get Review Item, but I'm certain the message exists. Was it deleted?**

Not necessarily. On the Claude API's beta Compliance API endpoint `GET /v1/compliance/review/items/{item_id}`, a 404 covers three cases: the message doesn't exist, it isn't flagged, or your credential can't read it. A real message that Anthropic never flagged for review therefore returns 404 too.

Even flagged messages may come back as 404. That can happen when the message is outside the organization of the credential you used, or when it belongs to your end customer's user profile or Workspace. Check that the message was flagged and that your credential belongs to the organization that the message is in.